The funding-digest skill, in the partner-built S&P Global plugin of the anthropics/financial-services repository, caps its deal table when there are too many deals for one slide. With more than 6 notable deals, it shows the top 6, prioritized by deal size, and adds the footnote "+N additional deals not shown." It also guards the links: if a `transaction_id` from the funding tool does not produce a valid Capital IQ URL, the link cell for that row is omitted instead of holding a broken link.